`/revise-claude-md`, a command in Anthropic's claude-md-management plugin for Claude Code, is organized as five numbered steps. Step 1, Reflect, asks what context was missing during the session. Step 2 finds the CLAUDE.md files. Step 3 drafts additions, Step 4 shows the proposed changes, and Step 5, Apply with Approval, makes the edits that the user approves. CLAUDE.md is the project memory file that these steps update with learnings from the session.